An insurance software vendor uses the Claude API under a paid contract. When the company consolidates into a new main office, Hiroshi from accounts payable asks an engineer friend how to fix the invoicing location. The friend, who has a self-serve account, tells him to edit the card on file.

That advice describes self-serve API accounts in usage tiers 1-4, where the billing address is tied to the payment method. Hiroshi's company has a more direct route. Customers on paid Claude API contracts can update their billing address directly in the Claude Console under Settings > Billing > Billing Addresses.

Hiroshi should enter the primary place of business receiving the product, in this case the new main office. The billing address determines how taxes are calculated on the company's Claude purchases.